**We use custom roles on Claude Enterprise. I assumed ticking "Projects" in the role is all it takes. Is it?**

That's one of six. A member on a custom role needs all six permissions to use Claude Code Projects, the public beta feature where Claude coordinates tasks as parallel threads. Turn them on in the role at **Organization settings > Roles** (claude.ai/admin-settings/roles):

* **Chat section**: **Chat**, **Code execution and file creation**, **Chat and Cowork unified**, and **Projects**
* **Claude Code section**: **Claude Code** and **Claude Code cloud sessions**

Don't skip the Claude Code section for members on a **Standard** or **Chat** seat. Those seats don't include Claude Code, but a member on one of them still needs **Claude Code** and **Claude Code cloud sessions** in their custom role.